**I've been asked to audit our team's eval for a Claude-based feature and don't know where to look. What areas should the audit cover?**

An eval health audit has five groups of checks, each answering one question:

1. **Task design:** are the cases right?
2. **Harness design:** is the scaffolding that runs the cases right?
3. **Metrics hygiene:** are cost and latency measured correctly?
4. **Grader design:** is the scoring right?
5. **Ability to detect the change you're after:** is there enough signal for the decision?

Work through all five before trusting the eval to rank models, prompts or configurations on the Claude API. The fifth group differs from the others in tying the eval to the specific decision you need it to support.